**The SearchIndex protocol and extensibility**

`SearchIndex` is the protocol that every index implements in the Python multi-index RAG (retrieval-augmented generation) pipeline from Claude Academy's Building with the Claude API course. It consists of two methods, `add_document()` and `search()`. A new search method, such as a keyword-based index, a graph-based search or a specialized domain index, only has to implement that interface. The `Retriever` class, which merges index results with reciprocal rank fusion, then incorporates the new index into the fusion process automatically.